**Letting Claude search with a tool: when it fits**

Letting Claude search means giving Claude a tool that searches an app's documents, with the app running each search Claude asks for. It suits a feature that answers questions about anything, such as a store's support chat. Asked "My blender broke. Can I return it, or is it covered by the warranty?", Claude can search for returns and then search again for the warranty. The cost is time: every search requires another request to the Claude API, so even one search takes two requests instead of one, and the user waits longer.